**Agents of type `multiagent_20261001`**

An agent whose multiagent type is `multiagent_20261001` has dynamic workflows (beta) in self-hosted Claude Managed Agents, with one exception: its definition can turn them off. Dynamic workflows let the agent write a script that starts many agents and combines their results, which the server executes in the background as a workflow run. Nobody has to request the run, since an agent of this type can start one without being asked.